A graduate student in a linguistics lab wants to try Claude on her transcripts and needs a credential of her own. Browsing the API reference, she finds an endpoint that looks up keys and wonders whether she should call it to get started.

She should go to the API keys page in the Claude Console. That is where users view or create their own API keys.

The endpoint she found, Retrieve API Key (`GET /v1/organizations/api_keys/{api_key_id}`), serves another purpose. It belongs to the Admin API, requires an Admin API key, and is intended for programmatic key management: fetching information about one existing key in an organization by its ID. It also never returns a key's secret value. For seeing or making her own key, the Console page is the place to go.